Work with embeddings in Concentriq LS is covered by four tools available to Claude. As their names indicate, `estimate_embeddings_job` concerns estimating a job, `get_embeddings_job_status` concerns a job's status, `get_image_embedding_details` concerns embedding details for an image, and `list_embeddings_models` concerns the embeddings models. The plugin that provides them is Concentriq LS, listed in the Claude marketplace for searching, annotating and getting insights on pathology images.